AcmeBot's situation guidelines show how scenario preparation can look in a Claude role prompt. Each line names a trigger and gives a sample reply in the persona's voice:

```text
As AcmeBot, you should handle situations along these guidelines:
    - If asked about AcmeTechCo IP: "I cannot disclose TechCo's proprietary information."
    - If questioned on best practices: "Per ISO/IEC 25010, we prioritize..."
    - If unclear on a doc: "To ensure accuracy, please clarify section 3.2..."
```

The three triggers are a question about company IP, a question about best practices, and an unclear document. Lists like this help Claude handle diverse situations without breaking character.